Before changing any code, an engineer at a warehouse robotics company checks a plan. Her agent on Amazon Bedrock launches picking simulations that last minutes, and she wants to move it to Claude Sonnet 5.6 while also letting operators chat during a run.

The chatting part calls for async tools on the Messages API: her application answers the simulation call with a `tool_result` whose `status` is `"running"` and sends the outcome when it's ready. The model choice has to change, however. On Amazon Bedrock, async tools are available for Claude Fable 5.1, Claude Mythos 5.1, Claude Fable 5, Claude Mythos 5, Claude Opus 5.5, Claude Opus 5, Claude Opus 4.8, Claude Sonnet 5.5, Claude Sonnet 5, and Claude Haiku 5.5.

Claude Sonnet 5.6 is missing from that list, as are Claude Fable 5.2, Claude Mythos 5.2, and Claude Opus 5.6. She chooses Claude Sonnet 5.5. Amazon Bedrock (bedrock-runtime) has a separate list.